**Decision Guide: Where a Piece of Work Goes at Blank Metal**

Elli Rader, Chief Revenue Officer of the AI-native engineering firm Blank Metal, told Anthropic how her team fits Claude to its work. Her account can be read as a series of questions.

**Does the model fit the workflow people already use?** Blank Metal's recurring test is whether the model can operate inside existing workflows or creates another context switch. Rader described Claude Cowork as a workspace and not just a chat window: connectors to Salesforce, Slack and M365 put Claude inside business workflows, and the Excel and PowerPoint add-ins met people in tools they were already using.

**Which product suits the job?** Client-facing deliverables, internal workflows and daily tasks go to Claude Cowork, the firm's primary tool. Engineering goes to Claude Code, which Rader said powers around 90% of that work across internal projects and client builds. For client implementations, the API is what gets deployed.

**Can the solution be reused?** Anything that can be packaged into a reusable skill is shared across the organization, so a problem solved once speeds up the whole team. The firm built a set of internal skills to remove friction points, and its brand voice and visual guidelines are embedded through skills, so decks, docs and deliverables from Cowork align automatically.

**Is an engineer needed?** Not for every idea, in Rader's experience. She built the first pass of a lead processor plugin in Cowork in about 20 minutes, and total development time stood at roughly an hour by the third version. That build showed her how much Claude could do without looping in engineering.